**I've always exported `BASH_MAX_OUTPUT_LENGTH` for Claude Code. I just added `bashOutputMaxChars` at 500000 too. Which wins, and do I get half a million characters?**

The setting wins, and no. Once `bashOutputMaxChars` is set, Claude Code ignores the `BASH_MAX_OUTPUT_LENGTH` environment variable.

The key, available in Claude Code v2.1.261 or later, limits how many characters of a successful Bash or PowerShell command's output Claude gets inline. It takes a positive integer, and Claude Code clamps it to between `4000` and `128000`. Your 500000 is therefore treated as `128000`, and a value below `4000` would be raised to `4000`. With the key unset, the default is up to 30,000 characters inline.